A music teacher asks a store's assistant for headphones that fold into a bag, cost under $120 and stay comfortable over glasses. She wants a handful of choices and a clear sense of why each one is there.

The `search-discovery` skill of the shopping agent in Anthropic's `anthropics/commerce-agents` repository sets the format. The agent shows three to six options in `present_products`, with the one it recommends first. Each pick has a `reason`, which is one clause naming the customer's own constraint that the pick meets, such as folding into a bag or fitting over glasses. When the options differ in a way that matters, the agent names that trade-off in the text. If the most comfortable pair folds less compactly than the others, the teacher should read that in the reply.